# Who does what: monitoring, review, storage and keys

Four duties surround the safety data that Claude traffic produces: running the automated checks, reviewing what they flag, storing the data, and holding the encryption key. Enterprise Frontier Safeguards (EFS), a Zero Data Retention (ZDR) offering in beta, divides them differently from Anthropic managed, the default option. Both give access to Claude's most capable models.

Monitoring is the duty the two share. Automated safety monitoring checks traffic under each, and Anthropic runs it. The cases that it flags are called Safety Cases.

Review is where they part. EFS keeps Anthropic Human Review off at all times, which puts every Safety Case in the hands of people at the customer's organization. Under Anthropic managed, the reviewer is either a small, specialized team at Anthropic or the customer's team.

Storage concerns Sealed Safety Data, the encrypted prompts, responses, and model reasoning. EFS writes it to the customer's bucket in the customer's cloud account, while Anthropic managed places it in Anthropic-managed storage.

Keys allow a choice in both arrangements. With EFS, the customer's own key is recommended and an Anthropic-managed key is the alternative. With Anthropic managed, encryption uses an Anthropic-managed key or the customer's key. Enterprise Data Controls is the feature that covers both review and the key on Anthropic managed.

Legacy ZDR, the third arrangement, sits apart from this division. It has no automated safety monitoring and retains no Sealed Safety Data, and its access to models and capabilities is limited.